**Q: I'm about to build tooling around the MCP Registry. Is it stable enough to depend on yet?**

Not fully. The MCP Registry, where Model Context Protocol (MCP) servers are listed, is currently in preview. Until it reaches general availability, two kinds of disruption may occur: breaking changes and data resets. Tooling written against today's behavior may therefore need updates, and data held in the registry may be reset.

If something goes wrong while you use it, report the problem on GitHub, in the issue tracker of the registry repository: https://github.com/modelcontextprotocol/registry/issues.